Lena is wrapping an administrative call in a small helper function for her fintech team's internal tooling, and she needs to decide which arguments the function should take in order to pull a service account out of a workspace.

The Claude API's Remove Workspace From Service Account endpoint takes two path parameters, both strings. `service_account_id` is the ID of the service account, and `workspace_id` is the ID of the workspace. They fill the two slots in the URL:

```
DELETE /v1/organizations/service_accounts/{service_account_id}/workspaces/{workspace_id}
```

The endpoint also accepts an `anthropic-version` header, an optional string, for example `anthropic-version: 2026-10-21`. Lena's helper can therefore require the two IDs and treat the version as optional. It must also send an OAuth access token with the `org:admin` scope, because Admin API keys are not accepted.